**The standard image convention in Claude's coordinates**

The standard image convention fixes where counting starts and which way each axis runs, and the coordinates that Claude returns for images follow it. Position `(0, 0)` is the top-left corner. The x value grows toward the right, and the y value grows toward the bottom. In a box written as `[x1, y1, x2, y2]` with top-left and bottom-right corners, the first pair therefore holds the smaller numbers and the second pair holds the larger ones.